**"Grant withheld" and "Action required" in Claude Enterprise**

"Grant withheld" appears on a role, and "Action required" appears on the Grants page, in a Claude Enterprise organization. They signal that a grant, a program issued by Anthropic, isn't in effect for a role or is on hold. Open Grants and fix the requirements that aren't met. If there is nothing to fix, contact your Anthropic account team.